**Three of our setups touch Claude's Files API: scripts with a Developer API key, a service on Claude Platform on AWS, and one on Google Cloud. One audit log for all?**

No, the right log depends on how each request is made, and every one of them has to be switched on. For the Developer API key scripts, use the Activity Feed of the Compliance API, which also covers the Claude Console and CLI sign-ins. For Claude Platform on AWS, enable AWS CloudTrail data events. For Claude Models on Google Cloud (Anthropic managed), enable Data Access logs in Cloud Audit Logs. Those Google Cloud logs can miss actions taken in the Claude Console, so turn on the Compliance API and read its Activity Feed for those.